The `view` query parameter on the Claude API's beta memory endpoints has a default that depends on the operation. Retrieve operations default to `full`. List, create, and update operations default to `basic`. Because `view` governs whether a `memory` or `memory_version` includes its `content`, a Retrieve a Memory request that omits the parameter returns the memory's content along with its other fields.